**Are message threads generally available on any Claude model yet?**

*I assumed the newer models like `claude-opus-5-6` had threads as a stable feature and only the older ones were still in beta. Is that right?*

No, there is no such split. Message threads, the Claude Platform feature that keeps a conversation on the server briefly so each later Messages API request carries only the new messages, are in beta on every model that supports them. That covers `claude-opus-5-6`, `claude-sonnet-5-6`, `claude-fable-5-2` and `claude-haiku-5-5` just as much as `claude-opus-4-5-20251101` or `claude-sonnet-4-6`. Whichever supported model you call, the request needs the beta header `message-threads-2026-08-12` along with the `thread` parameter.